Instead of a verdict such as "GREEN — sign it," a non-lawyer using the regulatory-legal plugin is told to expect "here's what I found and here are the questions to ask before you sign." Outputs become research for attorney review, while research, review, drafting and tracking all stay open to the user. Non-lawyers with attorney access and those without it both hear this explanation a single time during setup. The instruction comes from the cold-start-interview skill in the anthropics/claude-for-legal repository.